To confirm that code calls Claude through Google Cloud's Agent Platform, search its Anthropic SDK client name for `Vertex`, or lowercase `vertex` in Go. Matches include `vertex.WithGoogleAuth()` in Go, `VertexBackend` in Java, `AnthropicVertexClient` in C#, `Anthropic::VertexClient` in Ruby and `Anthropic\Vertex\Client` in PHP. All of them correspond to `AnthropicVertex`, the client for Claude Models on Google Cloud (Google managed).